**Beta header or request flag needed for images? Asking for both the Messages API and Managed Agents.**

Neither API needs anything turned on. Vision (sending images for Claude to analyze) is a stable feature that is always on in the Messages API and always on in Claude Managed Agents. You simply include the image.

One related control exists, and it only removes a source type. On the Claude API, Claude Platform on AWS and Claude Models on Google Cloud (Anthropic managed), an organization admin can disable **Allow images and PDFs by URL** in the Claude Console. It is on by default. When it is off, images with a `url` source are blocked, while base64 and `file_id` images continue to work.